**How long Claude Desktop waits before a forced update restart**

Seventy-two hours is both the default and the longest time that Claude Desktop allows before it is forcefully restarted to apply a prepared update. A Team or Enterprise administrator who wants updates applied sooner can shorten the wait to any whole number of hours down to 1. The integer policy key that holds this number is `autoUpdaterEnforcementHours`, which Enterprise plan owners can also set in Organization settings (beta).